Hannah added a specialized capability to her Model Context Protocol (MCP) server that goes beyond the core protocol. It works with one AI application, but another one ignores it completely, and she suspects a bug in her code.

This may simply be how MCP extensions behave. Extensions are optional additions that bring modular, specialized or experimental functionality on top of the core protocol. In specification version 2026-07-28 they are always opt-in and need explicit support from both sides: the client (the connector inside the LLM application) and the server (the service providing capabilities). Support is negotiated through capabilities. Clients declare theirs on each request, and servers declare theirs in their `server/discover` result. Hannah should confirm that her `server/discover` result declares the extension, then check whether the second application's requests declare it too.